Yesterday a bike-share operator's repair-guide plugin had a clear scan result. Today the developer sees "unavailable" and cannot tell whether his version has a problem or the results are simply out of reach.

The Plugins API on Claude Platform reports this as `content_scan.status` `errored` with `reason` `scan_unavailable` (hyphenated under the `ce-plugins-2026-09-01` beta). When results are unavailable, every scanned version in the response reads that way, even one whose scan is `completed`. Comparing versions separates the two cases:

1. Read the version again after a few minutes, and act on a changed result.
2. Otherwise list the plugin's versions. If this version reads differently there, act on that.
3. If another scanned version in the list does not read `scan_unavailable`, this version's scan could not run, so get a new scan.
4. Otherwise do not upload. Return to step 1, stopping at a limit of your own.